**Q: A colleague told me the LSEG swap curve command does more than chart rates, and that it actually suggests trades by comparing today's curve with history. True?**

Your colleague is right. In its final step, the LSEG Financial Analytics Plugin's `/analyze-swap-curve` command computes three curve metrics: the 2s10s slope, the 5s30s slope and the 2s5s10s butterfly. The numbers in those names are tenors in years, so 2s10s compares the 2-year and 10-year points and the butterfly involves the 2-, 5- and 10-year points. The command then identifies opportunities of four kinds: steepener, flattener, butterfly or swap spread trades. It bases those ideas on current levels versus historical norms.